A developer at a nonprofit is hand-writing type definitions for the invitation features of Anthropic's beta organization API. She reaches the actor type for invites and has to decide whether one fixed shape will describe it or whether her code must allow for several.

Several are needed. `BetaOrganizationInviteActor` is a union, meaning a value can be any one of its member types, and it has five members. Its definition reads:

```
BetaOrganizationInviteActor = BetaOrganizationInviteUserActor or BetaOrganizationInviteServiceAccountActor or BetaOrganizationInviteAdminAPIKeyActor or 2 more
```

Three members are named there: `BetaOrganizationInviteUserActor`, `BetaOrganizationInviteServiceAccountActor` and `BetaOrganizationInviteAdminAPIKeyActor`. The closing "2 more" brings the total to five. Definitions covering only those three named types would be incomplete, so her code has to leave room for the two further member types as well.